**Cache breakpoints around a turn-scoped system message**

`cache_control` is not allowed on the blocks of a turn-scoped system message (`clear_at: "next_user_message"`, Claude Messages API beta `mid-conversation-system-clear-at-2026-08-21`), because a cleared message never enters a prompt cache key. The breakpoint goes on the final block of the user turn before it, which in a tool loop is the last `tool_result`:

```json
[
  { "role": "user", "content": [
    { "type": "tool_result", "tool_use_id": "toolu_07", "content": "...",
      "cache_control": { "type": "ephemeral" } } ] },
  { "role": "system", "clear_at": "next_user_message", "content": "Report failures first." }
]
```

The top-level automatic caching field passes over turn-scoped messages when choosing its breakpoint.